A high school history teacher notices that his students take careful notes all term, then search online for review material the week before the test. He asks himself why the notebooks go unopened.

Notability's team saw the same pattern. Matt Todd, Senior Engineer at Notability, put it this way: "Most notes students take are one touch: they create them and never view them again." Studying has traditionally meant hand-built flashcards or online material that may not match the class, while the notes covering the exam topics sit unused.

That problem is why Notability built Notability Learn, its Claude-powered study layer. The goal was exam prep that asks students to assemble or organize nothing beyond the notes they already have. Chief Product Officer Marc Provost said Learn "is like a personal trainer," designed to help students get ready for exams "by removing as much friction as possible."